**The `compact-2026-09-04` beta in the Anthropic Ruby SDK**

`compact-2026-09-04` is the beta that lets the developer decide when a conversation is compacted. A request carrying the `compaction` param returns a single `compaction` block, and that block then replaces the messages it summarizes. In the Ruby SDK's beta tool runner, `#compact_before_next_turn` carries out this process for you. The runner does not add the beta on its own, so list it in `betas:` when creating the runner.

```ruby
runner = client.beta.messages.tool_runner(
  model: "claude-sonnet-5-6",
  max_tokens: 1024,
  betas: ["compact-2026-09-04"],
  messages: [{role: "user", content: "Find every page that mentions rate limits."}],
  tools: [search_docs]
)
```